**Briefing: the iOS Reference Map in the Zoom plugin for Claude**

The Zoom plugin is a partner-built Claude plugin kept in the GitHub repository anthropics/knowledge-work-plugins, under `partner-built/zoom-plugin`. Its README describes it as a tool for planning, building and debugging Zoom integrations. One of its stated jobs is to route a user into the right Zoom references without making that user read the whole doc tree first.

Among the plugin's files for the Zoom Video SDK is a short document titled "iOS Reference Map", stored at `skills/video-sdk/ios/references/ios-reference-map.md` inside the plugin directory. It says where the iOS documentation lives and which parts of the API deserve attention.

**Where the documentation lives.** The map names two docs anchors. The integration docs are at https://developers.zoom.us/docs/video-sdk/ios/, and the API class index is at https://marketplacefront.zoom.us/sdk/custom/ios/annotated.html.

**What to focus on.** Four API areas are listed. Session lifecycle comes first, paired with context models. Next are the delegate callbacks that concern participant state and media state. The third area groups the helpers for audio, video and share. Chat/command and advanced control surfaces make up the fourth.

**What was crawled.** The map closes with a crawl summary. It records 324 reference pages crawled and 23 docs pages crawled, and it notes that 22 markdown files were persisted from those docs pages.